Who is the "majority owner" of a county parks department? Its developer, building a trail-maintenance log assistant on Claude, stalls on that line of a checklist for Anthropic's Enterprise Frontier Safeguards (EFS, in beta) application.

The line doesn't apply. A public body such as a government agency provides a government web page that names it, and it can skip the majority owner, the finance figure and the registration details.

That last skip has a boundary. A separate legal entity, or a government-owned or controlled lab, enterprise or fund, still gives its registration details. A county-owned marina company applying for EFS would fall on that side.

If the Verification Portal, Anthropic's application site, asks the department for a business check, the developer should ask the account team or Anthropic support before starting it.